A team that already resumes paused Claude turns in ordinary requests might want the same ability for work submitted in batches or for conversations kept in message threads. Those combinations come with feature-specific rules, which the team should check before reusing its existing resume code there. The rules belong to Resumable Messages, which is in beta (header `resumption-2026-10-08`) on models such as `claude-haiku-5-5` and `claude-opus-5-6`, and they address both the Message Batches API and message threads as special cases.